A `system.message` event adds system instructions to a running Claude Managed Agents session. Its effect covers the turn in which it is sent and every turn after that. The event is needed because the agent's own `system` field cannot change during a session. The Messages API handles the same need differently, by appending a message with `role` `"system"` to `messages` at the point where the instruction starts to apply.